**The project is gone, yet its weekly task still runs**

Beatriz, an events coordinator, removed the old history that Claude Desktop had copied in after a third-party (3P) configuration change. On Friday, her vendor summary ran anyway, and it seemed to know nothing about the conference project it used to belong to.

Clicking **Remove** on the automatic copy of earlier third-party sessions, under **Import history** in **Settings > Import & export**, deletes copied sessions and the projects copied with them. It leaves copied scheduled tasks, live artifacts, designs, and slide decks in place.

That explains the vague summary. A scheduled task in the Claude tab whose project was removed continues to run, but it no longer has that project's description and memory. Beatriz will find an **Unlink** button on the task's page.